Counsel should confirm the trigger, scope and sanctions exposure cited in a drafted hold before it is issued, refreshed or released, since the draft gives only a starting-point read for the matter's forum. Behind this caution is a claim that preservation duties differ materially: state practice departs from federal common law (Zubulake, Residential Funding, Rule 37(e)), trigger timing, scope, sanctions and spoliation remedies change from state to state, and regulations like SEC Rule 17a-4 and HIPAA overlay civil rules in some matters. The caution and the claim both come from the `/legal-hold` skill in the `litigation-legal` plugin of anthropics/claude-for-legal.